# Runbook: replacing a domain blocklist with an allowlist

**Applies to:** a self-hosted Claude Managed Agents server where `web_search` and `web_fetch` are on and `web_tools.blocked_domains` currently blocks a list of domains.

**Background.** Two layers decide what an agent can read. Each agent has its own web search and web fetch restrictions, which behave as they do on the hosted service. Above them sit optional `web_tools` settings that bind every agent on the server. This procedure changes the server-wide layer.

**Steps**

1. Decide which domains agents need. Listing a domain in `web_tools.allowed_domains` also admits its subdomains, so `example.com` covers `docs.example.com`.
2. Remove `web_tools.blocked_domains` from the settings file. The server-wide blocklist can't be used together with allowed domains.
3. Add `web_tools.allowed_domains` with the chosen domains.
4. Apply the change.
5. Compare each existing agent's restrictions with the new list. An agent that names a domain outside the list now conflicts with the server's limits, and it should be updated before anyone starts a session with it.
6. Tell agent authors about the new list. The server refuses to save an agent that conflicts with the limits, such as one that lists a domain you haven't allowed.

**What stays the same.** Search queries are unaffected by the switch. Under the old blocklist and the new allowlist alike, every query goes to the search service that the inference provider uses, and it can contain text from the session.